**How long repeated work keeps going in Claude Code**

Thirty days is the longest that repeating work runs in a Claude Code session under the change made in 2.1.330 (November 20, 2026), provided the session itself stays running. A task that stops after a week may simply be older: those created before 2.1.330 keep the previous 7-day limit. The release also had these tasks say when they end. The features covered are recurring scheduled tasks and the `/loop` command.